100% of the code written by AI, with every change overseen by engineers: that is etoro's account of how its desktop platform for active traders was made. The company says something comparable would previously have needed more than a year of building. The product gives traders a customisable workspace combining market monitoring, research, trading, and portfolio management, and its name is etoro Edge.